Lucía maintains near-identical secret scripts for a wiki server and a ticketing server, and she is tired of editing both.

One script can serve both in Claude Desktop on 3P (third-party). The `oauth.clientSecretHelper` script, which prints an OAuth client secret for a `managedMcpServers` entry, normally runs with `CLAUDE_CODE_MCP_SERVER_NAME` set to that entry's `name`. The script should put the variable in double quotes, compare it with the names it expects, and not pass it to another command.

```sh
#!/bin/sh
case "$CLAUDE_CODE_MCP_SERVER_NAME" in
  wiki)    file=/etc/example/wiki-secret ;;
  tickets) file=/etc/example/tickets-secret ;;
  *)       exit 1 ;;
esac
secret=$(cat "$file") || exit 1
printf '{"clientSecret": "%s"}' "$secret"
```

Here the name only selects a fixed path. The output must still be exactly `{"clientSecret": "…"}`, with exit code `0` within 30 seconds.